A podcast platform submits a nightly bulk job to Claude that summarizes episodes for a publisher. Submission succeeds, so monitoring shows green, but in the morning every summary has failed.

The job is a message batch, sent with a user profile ID in the `anthropic-user-profile-id` header to attribute it to the publisher. Unless the workspace has a user profile attached, batch creation validates only the ID's format. A well-formed ID that would fail the remaining checks, such as one from a different organization, still produces a batch. Each request inside then ends with an `errored` result containing an `invalid_request_error`. The developer should monitor the per-request results for that error and verify that the stored `uprof_` ID is valid for the sending organization. The header covers every request in a batch, which is why the wrong ID affected all of them.